# Two Checks Compared: Visual Review and Quality Checklist in `/one-pager`

The `/one-pager` command in the Investment Banking plugin (Anthropic's GitHub repository anthropics/financial-services) builds a strip profile, a one-slide company profile arranged in four quadrants. It specifies two kinds of checking before the slide is handed over.

| | Visual review | Quality checklist |
|---|---|---|
| When | After the slide is created | Before delivery |
| Form | Four actions Claude performs | Eight conditions to be met |
| Ends with | A preview shown to the user for approval | Readiness to deliver |

During the visual review, Claude turns the slide into an image, inspects it for text overlap or cutoff, confirms that all data is populated without placeholders, and asks the user to approve the preview.

Some checklist items cover the same ground: all four quadrants must hold real data, no placeholder text may remain, and no text may overflow or be cut off. The remaining items add requirements on formatting and sourcing. Company brand colors must be applied, every section header needs an accent bar, the financial table must be properly formatted, and sources must be cited at the bottom. The last item sets the overall bar as investment banking quality, described as "GS/MS/JPM standard".

Delivery then consists of three items:

1. The one-pager as a PowerPoint (.pptx) file.
2. An image preview for quick review.
3. A summary of the key data points that were included.